**My tunnel proxy routes `wiki` to an MCP server that listens on `mcp`. Do I paste a full URL into the Claude Console?**

You enter the two parts separately. After you select your tunnel on the MCP server card for a new Claude Managed Agents agent, fill in these fields:

- **Subdomain**: `wiki`, the subdomain that your proxy's `routes` map sends to that server.
- **Path**: `mcp`, the path the server expects.

Then read the **Resolves to** line, which should show both values under the tunnel domain. For a tunnel whose domain is `abcd1234.tunnel.anthropic.com`, the result is:

```
https://wiki.abcd1234.tunnel.anthropic.com/mcp
```

MCP tunnels on Claude Platform are currently a research preview.